**Q: I thought I had to create a Managed Agents session first and send the user's question afterward. Can the first message go in the create call?**

It can. The body of Create Session (`POST /v1/sessions`, beta header `anthropic-beta: managed-agents-2026-04-01`) accepts an `initial_events` array, and a `user.message` event in that array carries the opening message. Alongside it you pass `agent`, `environment_id` and a `title`:

```json
{
  "agent": "agent_011CZkYpogX7uDKUyvBTophP",
  "environment_id": "env_011CZkZ9X2dpNyB7HsEFoRfW",
  "initial_events": [
    {
      "content": [
        {"text": "Where is my order #1234?", "type": "text"}
      ],
      "type": "user.message"
    }
  ],
  "title": "Order #1234 inquiry"
}
```

Passing `agent` as an ID string pins the agent's latest version for the session. The `environment_id` names the environment that defines the session's container configuration.